A drone-survey reporting product keeps credentials for many customers in Claude Managed Agents vaults. When one of them could not be refreshed last month, the team heard about it from the customer and then spent an hour working out which credential was at fault.

The Managed Agents webhook type `vault_credential.refresh_failed` covers this case, and it names the affected credential in `data.vault_credential_id`. Subscribe the endpoint to that type in the Console at Manage -> Webhooks, because an endpoint receives only the types it is subscribed to. Then add a branch to the Python handler:

```python
data = event.data
match data.type:
    case "vault_credential.refresh_failed":
        alert_oncall(data.vault_credential_id)
```

`event` is the verified result of `client.beta.webhooks.unwrap()`, and `alert_oncall` is the team's own paging function. The engineer on call now gets the credential's ID in the alert.